A developer who wants custom real-time video sessions inside a Flutter mobile app has a dedicated flow to follow in the partner-built Zoom plugin for Claude. That flow is the use case named Flutter Video Sessions. It belongs to the plugin's general skills and is published in the anthropics/knowledge-work-plugins repository on GitHub, under the `partner-built/zoom-plugin` directory.